`recalc.py`, the recalculation script in Anthropic's xlsx skill (anthropics/skills repository), reports its results as JSON. The `status` field is either `success` or `errors_found`. Alongside it come `total_formulas`, `total_errors` and an `error_summary`, which names up to 100 cells per error type. When more cells are affected, `locations_truncated` gives the number withheld. The skill tells Claude to trust `total_errors` and not the length of the list.